A team building a dashboard on its own OpenTelemetry collector for Claude for Excel, PowerPoint, Word and Outlook cannot chart the add-in's count of cell-edit collisions in Excel or its counts of document edits in Word. Claude for M365 neither delivers those counters to a custom collector nor places them on any span, and the same holds for its other counters except one. The counter that does arrive reports token usage as an event on `agent.stream` spans, under the name `office_agent.token.usage`.